**How to write `/claim-chart` CSV files that are safe to open in a spreadsheet**

The `/claim-chart` skill, part of the Litigation Counsel plugin in Anthropic's claude-for-legal repository, sets these rules for Claude when it writes a patent or civil chart to CSV. They are useful to know when inspecting the files.

**1. Produce two files for each chart.** CSV output is always required. `[chart-slug].csv` holds the values, and `[chart-slug]_sources.csv` holds the verbatim quotes, pin cites (exact-location citations) and notes.

**2. Check the first character of every cell value before writing it.** Six characters trigger the rule: `=`, `+`, `-`, `@`, tab (`\t`) and carriage return (`\r`).

**3. Prepend a single apostrophe (`'`) when one of them appears.** The prefix neutralizes formula interpretation in Excel and Sheets:

```text
before: =HYPERLINK(...)
after:  '=HYPERLINK(...)
```

**4. Apply the prefix in every spreadsheet format.** It covers CSV, XLSX and Sheets outputs.

**5. Log each cell that was changed.** The log lets the reviewer see which quotes were neutralized.

The reason for the rule is that charts quote evidence verbatim from adversarial material: opposing counsel's contentions, competitor product manuals, third-party prior art, scraped web pages, deposition transcripts and discovery productions. The skill warns that such text can contain strings like `=HYPERLINK(...)`, `=cmd|...!A1` or `+WEBSERVICE(...)`, which a spreadsheet will execute as formulas. When an attorney opens the file, the chart becomes a vector for data exfiltration or remote code execution (RCE). RFC 4180 quoting is not a substitute for step 3, because the leading `=` is still interpreted.